**Test plan: evaluating a Claude Fable 5.2 upgrade before release**

This plan measures how an existing agent behaves once it runs on Claude Fable 5.2. It has three test phases, with a cleanup of old prompts and harness text between the first and the second.

**Phase A: effort sweep.** The `effort` level governs how much Claude Fable 5.2 thinks, how many tool calls it makes, how long a turn takes and how many tokens it uses. Set it to `high` explicitly before anything else. Run the eval suite there, then repeat it at `medium` and at `xhigh`.

**Phase B: observation on long tasks.** Choose the longest agentic tasks available, run them, and record each place where one of five behaviors shows up:

| Behavior in Claude Fable 5.2 | Question for the reviewer |
|---|---|
| Early stop | Did the turn end with work left undone? |
| Needless approval | Did it ask permission that it didn't need? |
| Silence | Did it go quiet during a long turn? |
| Excess delegation | Did it delegate more than the task needed? |
| Adding instead of restructuring | Did it add to existing code where a restructure was wanted? |

**Phase C: single-change trials.** Each behavior that actually appeared gets its matching fix, whether added prompt text or other advice. Introduce the fixes one at a time. For every trial, record two results on the team's own tasks: the effect on the behavior and the token cost. If Phase B found both silence and early stops, Phase C holds two separate trials rather than one combined edit.